**`skipLfs` for plugin marketplace sources**

`skipLfs` is an option on Claude Code plugin marketplace sources, added in version 2.1.153 on May 28, 2026. It applied to two source types, `github` and `git`. With the option in use, Claude Code skipped Git LFS (Large File Storage) downloads both when it cloned the marketplace source and when it updated it.